**Installing `@zoom/videosdk-zoom-ui-toolkit`**

`@zoom/videosdk-zoom-ui-toolkit` is the npm package for the Zoom Video SDK UI Toolkit, Zoom's pre-built video conferencing interface for web applications. The Zoom plugin for Claude lists installation as the first implementation step and gives two commands. The first installs the toolkit, and the second installs React 18, a required peer dependency.

```bash
npm install @zoom/videosdk-zoom-ui-toolkit
npm install react@18 react-dom@18  # Required peer dependency
```